Fallback credit matters to one group of Claude developers: those who write their own retry after a request is refused. It is a beta feature of the Messages API, offered on select models, and it lowers the cost of resending a refused request to another model. The retry needs the `fallback-credit-2026-07-01` beta header, which the first request also sends, plus the `fallback_credit_token` that came back with the refusal. Server-side fallback and client-side fallback apply the credit for you, so code that relies on them has no token to handle.